# Worked example: moving a Ruby app on Amazon Bedrock to a newer Opus model

A Ruby application calls Claude in Amazon Bedrock through the `bedrock-mantle` endpoint, which serves the Messages API. It uses Claude Opus 4.7 (`anthropic.claude-opus-4-7`), a model open to every Amazon Bedrock customer. The team wants a newer Opus model and plans to have Claude Code do the edits.

**Step 1: upgrade the tool.** With Claude in Amazon Bedrock, Claude Code should be on its latest version:

```bash
claude update
```

**Step 2: check model access.** Claude Opus 4.8 (`anthropic.claude-opus-4-8`) is also open to all customers. Claude Opus 5 and Claude Opus 5.5 are served on `bedrock-mantle` without being listed as open, so the team looks up their criteria under Amazon Bedrock model access in the AWS console.

**Step 3: ask for the migration.** In Claude Code, the developer enters this prompt:

```text
/claude-api migrate this project to the latest Claude Opus model
```

**Step 4: run a small request.** To confirm that Claude Opus 5.5 answers from their account, the team runs a short script with the Ruby SDK's client for this endpoint, `Anthropic::BedrockMantleClient`:

```ruby
require "anthropic"

client = Anthropic::BedrockMantleClient.new(aws_region: "us-east-1")

message = client.messages.create(
  model: "anthropic.claude-opus-5-5",
  max_tokens: 1024,
  messages: [{role: "user", content: "Hello, Claude"}]
)

text_block = message.content.grep(Anthropic::Models::TextBlock).first
puts text_block.text if text_block
```

The script needs the `anthropic` and `aws-sdk-core` gems, each added with `bundle add`. It passes the region through `aws_region` and prints the first text block in the response.